Claude stages social posts in HubSpot as scheduled items and does not create them as published ones when it follows Anthropic's small-business plugin. The instruction reads "Stage as `SCHEDULED`, never `PUBLISHED`," and it applies to each post created with `POST /marketing/v3/social/posts`. The same rule is repeated for the `status` field in the field table of the HubSpot staging reference that ships with the plugin's canva-creator skill.